**Q: I maintain an MCP SDK and keep hearing about a "feature lifecycle". What does it actually give me?**

A schedule you can plan around. SEP-2596 (created 2026-04-17) gave individual Model Context Protocol features their own lifecycle, distinct from the revision lifecycle of the specification document. It covers four things:

- three feature states: Active, Deprecated and Removed
- the criteria and procedure for moving a feature between those states
- a minimum window between deprecation and removal
- the documentation that each transition requires

The stated goal is a predictable timeline, so that SDK authors and implementers can plan migrations when part of the protocol is retired. SEP-2596 is Final and kept as a historical record, so check the current MCP specification and changelog for the requirements in force.